**Q: So far our merchant agent, built on anthropics/commerce-agents, only has `performance-insights`. We want `catalog-listings` next. Is anything extra needed the first time a flow can stage changes?**

Yes. Every merchant agent in the commerce-agents reference has six base tools: `load_skill`, `apply_change`, `discard_change`, `save_memory`, `recall_memories` and `present_suggestions`. The first flow with a `stage_*` tool, here `stage_listing_update` in `catalog-listings`, also needs three things: the backend's `apply_change` and `discard_change`, the guardrails, and the approval surface.

The approval surface comes from the `## Commerce agent decision record` in your project's `CLAUDE.md`, which `/add-commerce-flow` consults. The rules for this are in the commerce-merchant-operations skill of the commerce-builder plugin.